**Q: I've managed social accounts for years, and plain captions are the easy part. My assumption is that Social Media & Scheduling - Automations.app can also draft scripts for short video. True?**

Yes, that assumption holds. The Claude marketplace listing for the Social Media & Scheduling - Automations.app plugin says it writes scripts for Reels and Shorts. Those scripts are one of four kinds of writing the listing names: captions, threads, Reels and Shorts scripts, and carousels. For video, note the exact wording: what the listing says the plugin writes for Reels and Shorts is the script. Threads and carousels round out the formats beyond the captions you already handle.